A platform admin at a biotech firm is reviewing a researcher's cap after refusing an increase, and she wants to know whether the cap was automatically bumped up. For most people the relevant value comes back empty, which puzzles her. In the Claude API's `SpendSummary` object, the `spend_summary` part of the Deny Spend Limit Increase Request response, `auto_raise` holds the automatic raise of the limit that `spend_limit_id` identifies. It is `null` unless two conditions hold: `source` is the member's own per-user limit (type `user`), and that limit has an automatic raise. When present, an example looks like this:

```json
"auto_raise": {
  "expires_at": "2019-12-27T18:11:19.117Z",
  "reverts_to": {
    "amount": "50000",
    "type": "amount"
  },
  "spend_limit_increase_request_id": "spend_limit_increase_request_id"
}
```

Members whose `source` is any other type show `null`.